An administrator's tool that writes a plain, unencrypted API key for Claude Desktop on third-party (3P) keeps working, because the app accepts the key and encrypts it at its next launch with secure storage available. Reading is where the risk lies: the tool receives the encrypted value. That value must never be copied into a bootstrap response, a managed profile, or the files of another device. Both rules concern the `configLibrary/` files, which hold keys saved in the in-app configuration window.